# Pairing session: finding out what a Python app sends to Claude

Two developers are inspecting calls made with the Anthropic Python SDK.

**Ines:** I can't tell whether this job is sending requests at all.

**Tomasz:** Set the `ANTHROPIC_LOG` environment variable to `info`. The SDK uses the standard `logging` module and writes one line per request at that level.

**Ines:** The requests are there. Can I see what's inside them?

**Tomasz:** Switch to `debug`, which adds request bodies. Your prompts will be logged, and credentials can be too, so keep that output private.

**Ines:** The body has a different `max_tokens` from the one I passed.

**Tomasz:** Check whether the call also passes `extra_body`. That option, like `extra_query` and `extra_headers`, exists for sending parameters that the SDK's types don't document, and it overrides a documented parameter of the same name. For security reasons, feed those options trusted data only.

**Ines:** It was in `extra_body`. I also want the request ID of each call.

**Tomasz:** That's a response header, so call the method through `.with_raw_response`, which resources and the client both offer:

```python
from anthropic import Anthropic

client = Anthropic()

response = client.messages.with_raw_response.create(
    max_tokens=1024,
    messages=[{"role": "user", "content": "Hello, Claude"}],
    model="claude-opus-5-6",
)
print(response.headers.get("request-id"))
message = response.parse()
print(message.content)
```

**Ines:** So `parse()` gives me what `messages.create()` would have returned. What about traces in our observability platform?

**Tomasz:** Register an OpenTelemetry tracer provider in the application. Once it's registered, each request that the SDK sends produces a span, and you can send the spans to that platform.